The Lumonic plugin for Claude, which connects Claude to permission-aware portfolio monitoring and reporting data, offers three tools whose names begin with `lx_` and that work with LX expressions:

```
lx_validate
lx_resolve
lx_traceback_url
```

Lumonic's Claude marketplace listing names validating LX expressions and inspecting source context or traceback links among the things the plugin can be used for.